The beta header `output-300k-2026-03-24` raises the maximum output to 300k tokens on the Message Batches API. It works with Claude Sonnet 5.5, Claude Opus 5.5, Claude Opus 5, Claude Sonnet 5, Claude Haiku 5.5, Claude Opus 4.8, Claude Opus 4.7, Claude Opus 4.6 and Claude Sonnet 4.6. For Claude Sonnet 5.5, the larger batch limit compares with 128K tokens on the synchronous Messages API.